A backend developer at a logistics firm writes services in TypeScript, and her company has set up Claude inside its Microsoft Azure environment. She has started hand-writing HTTP calls to reach the model and wonders whether a ready-made library exists.

One does: the Anthropic SDK for Microsoft Foundry, a TypeScript library published on npm under the name `@anthropic-ai/foundry-sdk`. It offers convenient access to the Claude API by way of Microsoft Azure AI Foundry, which is the route her company uses. She installs the package, imports its client class and sends messages through it in place of her own request code.

```bash
npm install @anthropic-ai/foundry-sdk
```

```ts
import { AnthropicFoundry } from '@anthropic-ai/foundry-sdk';
```